An engineering lead wants her own code to decide which data calls happen, in what order, and when. She also needs answers that come with citations, because the analysts who read her pipeline's output ask where each number came from.

S&P - Deterministic Retrieval, a Claude marketplace plugin built by Kensho, addresses both needs according to its listing. The listing says that the plugin uses defined parameters and structured queries, and that it returns fast, predictable, cited results from S&P Global data. It also states that the customer keeps full control over three things: orchestration, tool selection and execution. For the engineering lead, that means her system chooses among the plugin's tools, such as `get_prices_from_identifiers` or `get_earnings_from_identifiers`, and governs how they run.